**`workspace_policy_violation`, `baa_confirmation_required`, `storage_profile_mismatch`**

`workspace_policy_violation` is a Claude Admin API error code for attaching an Enterprise Frontier Safeguards (EFS, beta) Google Cloud Storage bucket to a workspace. It means that your organization's policy refuses the request, for example by requiring Anthropic Human Review, so change the policy first. `baa_confirmation_required` means that the organization has a Business Associate Agreement (BAA): turn on EFS in the Claude Console and select the checkbox about protected health information. `storage_profile_mismatch` means that the bucket and workspace need the same user profile, or both need none; follow the `message`.